The ADITUS Evo connector, an MCP connector in the Claude marketplace that links AI assistants with the ADITUS Evo event platform, lists a group of tools that each delete a single record identified by its ID. They cover events, exhibitors, booths, articles, article groups, selections, access classifications and access timeslots. Examples from the listing include:

```
delete_events_by_id
delete_exhibitors_by_id
delete_booths_by_id
delete_articles_by_id
delete_article_groups_by_id
delete_selections_by_id
delete_access_classifications_by_id
delete_access_timeslots_by_id
```